**Running the SDK tool runner without a message thread**

Unless told otherwise, the Claude SDKs' beta tool runner works through a message thread, the beta feature that holds a conversation server-side for a short time. You can opt out at creation. Go is the one SDK that phrases this as a true value: `BetaToolRunnerParams{DisableThread: true}`. The rest set a thread option to false. Java uses `ToolRunnerCreateParams.builder().thread(false)`, C# uses `ToolRunner(parameters, tools, thread: false)`, TypeScript uses `toolRunner({ ..., thread: false })`, PHP uses `toolRunner(..., thread: false)`, Ruby uses `tool_runner(..., thread: false)`, and Python uses `tool_runner(..., thread=False)`.